**My understanding is that the three-axis assertion format in clinical-note-extract isn't unique to Anthropic and that other clinical text tools use the same shape. True?**

According to the skill's own assertion-classes reference, yes. The clinical-note-extract skill in the anthropics/healthcare repository describes each clinical finding on three independent axes: `presence` (present, absent or possible), `temporality` (current, historical or hypothetical) and `experiencer` (patient, family member or other). The reference states that this model is the output shape used by cTAKES, MedSpaCy, Amazon Comprehend Medical and Google Healthcare NLP. It also identifies the model as the ConText orthogonal-axes model, published by Harkema, Dowling, Thornblade and Chapman in 2009.